**Both of my thinking presets return 400 on Claude Mythos 5.2**

*I have a "quick" preset and a "deep" preset in my Messages API code. Each one fails. What happened?*

```text
thinking: {type: "disabled"}
thinking: {type: "enabled", budget_tokens: N}
```

Claude Mythos 5.2 and Claude Fable 5.2 answer both settings with a 400 error. The first tries to switch thinking off, and the second is manual extended thinking with a token budget. These models always use adaptive thinking, in which the model determines when and how much to think. Rebuild your presets on the effort parameter, which controls how deeply the model thinks. All five effort levels are supported, and `high` is the default, unchanged from Claude Fable 5.1.